Two prompt additions improve a headcount reconciliation draft in Claude Cowork, where a "break" is a difference among the roster, plan, and payroll. "Show the loaded-cost impact of each break" converts a count into a number that leadership reacts to. Adding "compare to last month's recon and highlight new breaks" narrows the follow-up work to only what moved.